Attribution is what makes a round of eval results usable: the team must be able to say which change caused the cheaper bill or the lower score. Cutting effort and trimming the prompt of a Claude app at the same time leaves two possible causes for whatever follows. A cost-reduction search keeps outcomes traceable by moving exactly one axis in each round, a rule stated as "one lever per round, frozen arm".